A pet adoption app drops web search from its free tier, and every free-tier call to the Claude Messages API begins failing. The web fetch tool definition still contains this filter in `url_sources`, the parameter that limits which origins make a URL fetchable:

```json
{
  "type": "web_fetch_20250910",
  "name": "web_fetch",
  "url_sources": {
    "server_tool_results": {
      "type": "only",
      "tools": [{ "type": "tool_reference", "name": "web_search" }]
    }
  }
}
```

Each `tool_reference` name has to match a tool in the request's `tools` array, or the request fails with an error. Because `web_search` is no longer there, the developer must either restore it or rewrite the filter. The kind of tool matters as well. Filters under `server_tool_results` name a server tool, either `web_search` or `web_fetch`, while filters under `client_tool_results` name client tools, the ones the application runs itself.